**What a new session's payload specifies**

Creating a Claude Managed Agents session (beta) on Claude Platform on AWS or Google Cloud (Anthropic managed) means saying which agent runs and in which container configuration, and the curl examples also add an opening message and a label. The agent ID `agent_011CZkYpogX7uDKUyvBTophP` goes in `agent`, and the environment ID `env_011CZkZ9X2dpNyB7HsEFoRfW` goes in `environment_id`. The user's question about an order goes in `initial_events`, while "Order #1234 inquiry" goes in `title`. Both platforms use these four fields in the Create Session body.